On his first day with a video project, Anselm opens an empty C++ file and wants to create the SDK's main object and prepare for event callbacks. He does not yet know which files to include.

For the Zoom Video SDK for Windows, the API reference in the partner-built Zoom plugin for Claude (anthropics/knowledge-work-plugins) pairs three core headers with what they declare:

```cpp
#include "zoom_video_sdk_api.h"              // CreateZoomVideoSDKObj, DestroyZoomVideoSDKObj
#include "zoom_video_sdk_interface.h"        // IZoomVideoSDK
#include "zoom_video_sdk_delegate_interface.h" // IZoomVideoSDKDelegate
```

`zoom_video_sdk_api.h` supplies the create and destroy functions. `CreateZoomVideoSDKObj()` returns an `IZoomVideoSDK*`, the singleton entry point to the SDK, and that interface is declared in `zoom_video_sdk_interface.h`. The delegate type `IZoomVideoSDKDelegate` comes from `zoom_video_sdk_delegate_interface.h`. Event callbacks are registered through the entry point's `addListener(delegate)` method. Anselm puts all three lines at the top of his file.